At a freight insurance broker, the server that vets employee prompts to Claude usually answers in under a second but occasionally stalls, and the developer wants to control how long Claude waits.

The broker uses Inference hooks, the Claude Enterprise feature that holds each prompt for an allow or deny verdict from the organization's AI security server. The wait is set by **Prompt verdict timeout (ms)**, which takes 1 to 10,000ms and defaults to 5,000ms. It appears under the **Check prompts and tool calls** switch, or under **Failure handling** when the settings page has no such switch.

This budget spans the entire exchange, and a late verdict is treated as an unreachable server. The right value is therefore the lowest one that the server can reliably meet. A number below that turns ordinary slow answers into failures.